**`isLocalDevMcpEnabled` set to `false` in Code sessions**

`isLocalDevMcpEnabled` is a Claude Desktop on 3P configuration key. When it is `false` and `allowedPluginMcpServers` is unset, a Code session refuses local (stdio) MCP servers bundled in plugins from marketplaces or in plugins that users install themselves. It also refuses local servers that users define on Claude Code's side, for example with `claude mcp add`. Servers of plugins that the organization requires or installs automatically are the exception. Remote servers from marketplace and user-installed plugins still connect.